**Individual email invitations in Claude Team and Enterprise**

Individual email invitations are the method to use when an admin needs to review members before they join a Claude Team or Enterprise organization. The alternative, a shared invite link, adds people automatically regardless of the new member approval setting. Link joiners wait for an admin only when the seat limit is reached or, on some plans, when a university email address makes them subject to that setting.